**I'm new to open-source licenses. If I build on the assistant-ui components that come with the Claude Managed Agents assistant-ui quickstart, what am I allowed to do with them, and what do I have to do in return?**

Those components carry the MIT license, copyright (c) 2025 AgentbaseAI Inc. It lets any person who obtains a copy, free of charge, use, copy, modify, merge, publish, distribute, sublicense and sell copies of the software. The condition is that the copyright notice and the permission notice be included in all copies or substantial portions. The software comes "as is", without warranty of any kind, express or implied, and the authors or copyright holders aren't liable for any claim, damages or other liability.